**The Bedrock course notebook has both run_tool and run_tools. Is one of them a typo or a leftover?**

Neither. They are two separate Python functions in the notebook for Claude Academy's "Claude with Amazon Bedrock" course, and they sit in the same cell with `run_tool` first.

`run_tool(tool_name, tool_input)` is the router for a single tool. It matches the name, such as `"set_reminder"`, calls the corresponding function with `**tool_input`, and raises an exception if the name is unknown. `run_tools`, with the plural name, is defined after it and collects the `toolUse` parts.

When you add a tool, the course's two edits are a new schema in the `tools` array and a new branch in `run_tool`, the singular one.